`aws-external-anthropic:AssumeConsole` is what the IAM principal needs in order to sign in to the Claude Console on Claude Platform on AWS. For someone setting up a customer-managed encryption key (CMEK), it's one requirement among several. That person must hold the **Admin** role in the Claude Console as well. In the AWS account that hosts the organization, they must be able to create AWS KMS keys with `kms:CreateKey` and set key policies with `kms:PutKeyPolicy`.